`anthropics/anthropic` is the source address of the Anthropic Terraform provider (beta), and no other address is official. The exact value matters because a Terraform provider runs with access to your Anthropic credentials. A provider installed from a different address could read those credentials. The address goes in the `required_providers` entry:

```hcl
anthropic = {
  source = "anthropics/anthropic"
}
```